Members of an astronomy club submit night-sky photographs, and the club's developer added a check that turns away any file larger than 5 MB on disk before passing it to Claude on Amazon Bedrock. The check measures the wrong thing.

For Claude vision on Amazon Bedrock and Amazon Bedrock (bedrock-runtime), the 5 MB per-image limit applies to the base64-encoded image. The validation should therefore run after encoding, on the string that goes into the `data` key of the image source, and not on the original file.

Two other restrictions hold on these platforms at the same time. The total request size is lower, so photos that each pass the per-image check still have to fit within the request limit together. And base64 is the only source type, so a member's photo cannot be sent by URL or by Files API `file_id`.